**`127.0.0.1` or `localhost` in the Workforce Identity redirect**

Most identity providers regard `127.0.0.1` and `localhost` as different hosts. Workforce Identity sign-in in Claude Desktop on 3P, used with Google Cloud's Agent Platform (formerly Vertex AI), redirects to `127.0.0.1` by default, which makes that address the one to register. The exception is a provider that allows only `localhost` in a registered redirect URI. There, register `http://localhost/callback`, or `http://localhost:<port>/callback` if `redirectPort` is set, and tell the app to match by giving the value `localhost` to the `redirectHost` field of `inferenceVertexWorkforceOidc`.